A student inherits an immigration case that has already passed through several cohorts. She wants to understand how it reached its present state, and she wonders whether the older transfer notes were cleared out when each term ended.

In the legal-clinic plugin (Claude for Law School Clinics), in Anthropic's claude-for-legal GitHub repository, handoff memos stay on disk. These are the per-case memos written at the end of each semester. Historical handoffs are useful for two reasons: they are the clinic's own record of case transitions, and they let students see how a case evolved across semesters.

Because `handoffs/` has one folder per semester, such as `2026-spring`, `2026-summer` and `2026-fall`, and each memo is named `[case-id].md`, she can open her case's memo in each semester folder where it appears and read them in order.